A natural history museum offers a chat helper that answers volunteer guides' questions by running several searches in a row. The work is routine, but the developer wants quick answers, good search results and a smaller token count.

Claude Sonnet 4.6 matches that profile. Anthropic launched it on February 17, 2026 as a balanced model that combined speed and intelligence for everyday tasks. It delivered improved performance on agentic search, where the model carries out searches itself, while consuming fewer tokens.

At launch, Claude Sonnet 4.6 supported extended thinking and a 1M token context window, which was in beta at that point. The 1M window left beta for Sonnet 4.6 on March 13, 2026, at standard pricing, and requests over 200k tokens began working automatically with no beta header.